**Q: New to this. If a song is on in another room, can I ask Claude what it is, or does the Sonos plugin just send commands?**

You can ask. The Sonos plugin for Claude reads information as well as starting and pausing audio: its listing in the Claude marketplace says you can "see what's playing anywhere in your home". That wording covers the whole home, so a song playing in another room is included.

Two of the listed tools relate to this kind of question. One is `get_now_playing`, whose name matches the what's-playing capability. The other is `get_households_and_groups_and_players`, named for the households, groups and players of a Sonos system.